Building a status dashboard, Elena notices that an agent deployment her team archived last week still shows as running. She wants a reliable way to tell live, halted and retired deployments apart.

The read-only attributes of `anthropic_beta_deployment`, a resource in the Anthropic Terraform provider, explain it. `status` is computed and has only two values, `active` and `paused`. An archived deployment reports `active` with `archived_at` set to the time of archiving, and `archived_at` is null when the deployment is not archived. Elena's dashboard therefore has to read `archived_at` alongside `status`.

For halted deployments, `paused_reason` says why the deployment is paused. It is non-null exactly when `status` is `paused` and null otherwise. The remaining read-only attributes are `id`, the deployment's unique identifier, and the timestamps `created_at` and `updated_at`.